**Claude is in the middle of a turn and I want it to stop using Bash altogether. Can I block that now in Claude Code, and does it hurt caching?**

Yes, you can. Add the bare tool name `Bash` as a deny rule through `/permissions`, even mid-turn, or edit a settings file directly. From the next request on, Claude can't call that tool. `WebFetch` and other bare names work the same way.

The prompt cache effect depends on tool search. When it's active, the default on supported models, the request's tool definitions stay the same and the cached prefix survives. If tool search is unavailable or disabled, Claude Code drops the definition from the next request, which invalidates the cache. Removing the rule later invalidates it again.